The task estimate for a real-estate listing agent includes two days labelled "build page fetching and search for our worker." The agent runs on Claude Managed Agents in a `self_hosted` environment, where the team's own worker process handles tool work, and it has to look up neighborhood information online.

Those two days can come off the estimate. The built-in `web_search` and `web_fetch` tools of `agent_toolset_20260401` always execute on Anthropic's servers. That holds for `cloud` environments and for `self_hosted` environments, so the worker never runs them. The worker's responsibility is the file and bash tools.

To get web access, the team lists both web tools in the toolset's `configs` and sets `enabled: true` on the ones the job needs: `web_search` to find pages, `web_fetch` to read a URL. Sites known in advance go in `allowed_domains`.